Priya maintains a Model Context Protocol (MCP) server for her company's billing tools. She has been shipping workflow instructions through a format she made up herself, and she wants to know whether a standard exists and whether it is settled enough to adopt.

A standard does exist. The Skills extension for MCP is an official extension with the identifier `io.modelcontextprotocol/skills`. Its published specification lives in the GitHub repository modelcontextprotocol/ext-skills, and the Skills Over MCP Working Group maintains it. Its proposal, SEP-2640, has the status Final.

A Final proposal does not mean that every tool handles the extension yet, because SDK and host support is still being implemented. Before Priya replaces her own format, she should check the MCP client support matrix and the implementations list in the ext-skills repository to see whether her SDK and her users' host applications are covered.